Before a colleague adds a posting tool to Claude, an operations lead at a bicycle shop wants an inventory: which pieces come with it, and which outside site does it talk to?

The marketplace listing for JuzPost - Social Media Scheduler, a plugin for Claude, answers under the heading "What's included." There are five items. One is a connector named Juzpost, the link to the service, which connects to www.juzpost.com. Two are skills: `setup`, which deals with connecting, workspaces and access problems, and `social-media-scheduler`, which drafts, schedules and publishes posts. The last two are commands: `/post`, for drafting and scheduling one post from a short brief, and `/queue`, for viewing scheduled, failed and draft posts. Her inventory therefore reads one connector, two skills and two commands, with www.juzpost.com as the site the connector reaches.